# Briefing: Legal Research and Citation Tags in the deposition-prep Skill

**Subject.** How the deposition-prep skill in Anthropic's claude-for-legal litigation-legal plugin handles legal authority.

**What gets researched.** Claude is instructed to look up the deposition rules for the forum and the witness type: FRCP 30 or the state equivalent, local rules, and the judge's standing orders on depositions. It is to cite primary sources. For a corporate representative (30(b)(6) or state equivalent), the research extends to that procedure, because topic designation, binding the entity, and personal versus corporate knowledge have distinct rules. Claude is to confirm the designated topics, the person produced and the scope of binding testimony.

**When results are thin.** A rule called "no silent supplement" applies if the configured research tool (Westlaw, CourtListener, Trellis, Descrybe or a firm platform) returns few or no results for the forum's rules or for a cite needed for impeachment. Claude is to report what it found and stop, without turning to web search or model knowledge unasked. It offers four options: broaden the query, try a different tool, search the web, or leave the `[UNCERTAIN]` marker and stop. A lawyer makes the choice about lower-confidence material.

**How authorities are tagged.** Every rule reference, case cite and authority carries a tag showing its origin.

| Origin | Tag |
|---|---|
| Legal research connector | `[Westlaw]`, `[CourtListener]`, `[Trellis]`, `[Descrybe]` or the MCP tool name |
| Web search | `[web search — verify]` |
| Recalled from training data | `[model knowledge — verify]` |
| Partner or senior associate | `[user provided]` |

Document citations by Bates or production number retain their native source. The skill warns that citations tagged `verify` carry higher fabrication risk and should be checked before the deposition. Tags are never to be stripped or collapsed.